An on-call operations lead, Rafael, is writing a runbook step titled "see whether Anthropic has warned us or asked us something." His company uses Claude Platform on AWS, and he wants one command that a tired colleague can paste.

List Review Notices fits. This beta endpoint returns Anthropic's compliance review notices, whose kinds are `response_requested`, `warning`, `question` and `action_taken`. The complete call on Claude Platform on AWS is:

```bash
curl https://aws-external-anthropic.$AWS_REGION.api.aws/v1/compliance/review/notices \
    -H 'anthropic-version: 2026-10-21' \
    --aws-sigv4 "aws:amz:$AWS_REGION:aws-external-anthropic" \
    --user "$AWS_ACCESS_KEY_ID:$AWS_SECRET_ACCESS_KEY" \
    -H "x-amz-security-token: $AWS_SESSION_TOKEN" \
    -H "anthropic-workspace-id: $ANTHROPIC_AWS_WORKSPACE_ID"
```

Rafael's runbook lists five variables to set first: `AWS_REGION`, `AWS_ACCESS_KEY_ID`, `AWS_SECRET_ACCESS_KEY`, `AWS_SESSION_TOKEN` and `ANTHROPIC_AWS_WORKSPACE_ID`. Without query parameters, a page holds up to 20 notices, newest first, and a non-null `next_page` is the cursor for the following page.